**Q: I've watched integrations fall over under load before. What should I get from the backend teams before an agent's first production run?**

Anthropic's article "Don't let infrastructure slow down your agent build" covers this as a week-one request called backend access and capacity. It has three parts: API access to each live system the agent will call, that system's connection and rate limits, and a replica you can load test with bursts and retries before the first production run. System owners usually own the request. The article names two things that can slow it down, which are exposing an API and provisioning the replica.